An invoice-matching product is about to ask existing customers for a different set of permissions, and its product manager fears that sending them through approval a second time will cut them off or fill their inboxes with disconnection notices.

Under Linked billing, the beta Claude Platform OAuth feature through which a customer's Claude organization pays for an app's Claude API usage, those permissions are called scopes. When a linked customer approves the app again with other scopes, the old connection ends and a new one replaces it. The customer therefore stays linked. Anthropic sends no email for this replacement, so the customer's Admin and Billing members get no notice that a connection ended. They get no linking email either, since approving again while still linked doesn't send one. If the product manager wants customers to have a confirmation of the change, the product has to supply it.